Priya leads a small analytics team at a logistics firm. Several of her colleagues want to put data questions to Claude, and she has two concerns. She does not want each person explaining the database separately, and she wants oversight of the querying. Her team also works in Claude dashboards, so a tool that cannot be used there is of little help.

The summary line of the Blaze SQL listing in the Claude marketplace touches each point. It describes querying databases such as SQL Server, PostgreSQL and Redshift "with shared context, governance, observability," and then states: "Works in Claude dashboards." Shared context matches her first concern, governance and observability match her second, and the final sentence covers where her team works. These are the listing's claims about the Blaze SQL plugin, which is also written BlazeSQL.